Oren is writing a retrospective for his team's newsletter about autumn 2025 in the Model Context Protocol (MCP) community. His notes say SDK maintainers had some deadline in mid-November, but he cannot recall what it was for.

The implementation plan of SEP-1730, the MCP SDK tiering proposal created on 2025-10-29, set out the schedule:

- Nov 4, 2025: finalize the simplified conformance test suite.
- Nov 14, 2025: SDK maintainers self-assess and apply for tiers.
- Before the November spec release: initial tier assignments.

Two more items were listed without dates: implementing full compliance tests and implementing automatic issue tracking analysis for SDKs.

Oren's mid-November deadline was the Nov 14 self-assessment and application step. He should describe these as planned dates, because the proposal is preserved as a record of the design as accepted and does not reflect changes made after finalization.